**Soft delete, hard delete and expiry under `slab/` in EFS storage**

Versioning is on in the Amazon S3 bucket that a customer holds for Enterprise Frontier Safeguards (EFS), so "delete" can mean three things. A soft delete is `s3:DeleteObject`. A hard delete is `s3:DeleteObjectVersion`, which permanently removes a version. Expiry is removal by a lifecycle rule. The Terraform setup treats each differently for `slab/`, a folder of retained data.

*Soft delete* is available to Anthropic's maintenance role. Its policy, `anthropic-maintenance`, also gets and puts objects and aborts or lists the parts of multipart uploads, across `slab/`, `media/`, `slab-manifest/` and the matching folders in `safeguards-data/`. Neither `s3:DeleteObjectVersion` nor `s3:ListBucketVersions` appears in it. The remaining grants include reads of the bucket configuration, `kms:GenerateDataKey` and `kms:Decrypt` by way of S3 only, and `s3:ListBucketMultipartUploads`. Anthropic was not making that last call when the file was written; it is included so that future use requires no update.

*Hard delete* is closed to everyone by the bucket policy:

```hcl
{
  Sid       = "NobodyHardDeletesSlabVersions"
  Effect    = "Deny"
  Principal = "*"
  Action    = "s3:DeleteObjectVersion"
  Resource  = ["${local.bucket_arn}/slab/*", "${local.bucket_arn}/safeguards-data/slab/*"]
}
```

This is one of four denies with principal `*`. The others are `OnlyThisStacksAnthropicRoles`, `NoAnthropicRoleUnderAPath` and `RequireTls`, the last of which refuses `s3:*` on bucket and objects when `aws:SecureTransport` is `false`. A single allow, `S3DeliversInventoryReports`, brings the policy to five statements.

*Expiry* is therefore how versions leave these two folders: lifecycle rules drop noncurrent versions after 3 days, and the deny does not stop them. An owner who wants to empty the bucket must first remove `NobodyHardDeletesSlabVersions`.